An aquarium-supply shop tested its tank-setup advisor with Claude Sonnet 4.6 on the Claude API, where long hobbyist conversations were condensed automatically. Now the team is choosing an AWS route for production.

The condensing is threshold compaction (beta), turned on in the Messages API by a `compact_20260112` edit with the `compact-2026-01-12` header. Claude Sonnet 4.6 belongs to a group of five models, with Claude Sonnet 5.6, Claude Opus 5.6, Claude Opus 4.6 and Claude Fable 5.2, that share the same gap. Each supports compaction on the Claude API, Amazon Bedrock (bedrock-runtime), Claude Platform on AWS, and Claude Models on Google Cloud (Anthropic managed), yet none is listed for it on Amazon Bedrock, the listing separate from bedrock-runtime.

To keep Claude Sonnet 4.6, the shop can pick bedrock-runtime or Claude Platform on AWS. On Amazon Bedrock itself, Claude Sonnet 5.5 and Claude Sonnet 5 are listed.